Markets have moved, and Ingrid suspects that a retired couple's accounts no longer match the mix they are meant to hold. She wants to see how far off they are and weigh a fix with taxes in mind.

The `/portfolio-rebalance-review` skill in Anthropic's Claude for Financial Advisors plugin starts with the review. It covers performance, model mapping, and drift, which is the gap between the holdings and the IPS or model that the accounts are measured against. It then drafts a tax-aware rebalance plan for Ingrid to evaluate. If she wants other ways to get there, she asks, since alternatives come on request.

The skill also drafts a memo documenting the advisor's rationale. The plan stays a draft for her judgment, because in this plugin the advisor makes the recommendation.